**Slightly alarmed: we use CMEK and got one `cmek_preserve` event. Has our whole dataset been taken off our key?**

No, only the preserved content moved. For an organization with a customer-managed encryption key (CMEK), when Anthropic preserves specific content past the standard retention window, it re-encrypts that content outside your key. The purpose is to let the investigation continue independent of your key. All other retained content stays under your key as before. The `cmek_preserve` event, which Access Transparency writes to your Compliance API Activity Feed, is your record that the movement took place. Its `resource_details` object describes the content involved, and `accessed_at` shows when it was preserved.